A gateway that reads its Claude organization's limits at startup, rather than hardcoding them, can do so in Python with an ordinary `for` loop and no paging code. The loop reads `entry.group.type` for the kind of group and walks `entry.limits` for `limit.type` and `limit.value`. It should test `entry.models` before using it, since that field may be null or empty. With an Admin API key in `ANTHROPIC_API_KEY`, the Rate Limits API call to use is `client.organization.rate_limits.list()`.

```python
client = anthropic.Anthropic()

for entry in client.organization.rate_limits.list():
    print(entry.group.type, entry.models or [])
    for limit in entry.limits:
        print(limit.type, limit.value)
```